The Releases listing for MCP tunnels in Claude Enterprise records versions and digests for the tunnel stack, the set of components that includes `tunnel-client`, `setup` and `mcp-proxy`. Installing or upgrading the stack involves outbound connections on TCP port 443. Helm, cluster nodes and Docker reach `us-docker.pkg.dev` or the organization's own registry mirror. For verification beforehand, cosign reaches `us-docker.pkg.dev` and `tuf-repo-cdn.sigstore.dev`.